**`nextPageToken` and `newStartPageToken`**

`nextPageToken` and `newStartPageToken` are the two tokens that can appear in a Google Drive API v3 `GET /changes` response, and a response contains one or the other. A `nextPageToken` means more pages of changes remain. A `newStartPageToken` means the client has caught up. The endpoint reference in the google-drive plugin of `anthropics/claude-tag-plugins` says to store that second value for the next sync, when it serves as the cursor passed in `pageToken`.

```
nextPageToken       more pages
newStartPageToken   caught up; store it for next time
```